**Q: What does the tax-season-organizer skill in Anthropic's small-business plugin actually pull from my accounting tools, and is it only for US taxes?**

Yes, it is US-only in both of its modes. The skill lives in the small-business plugin in the GitHub repository anthropics/knowledge-work-plugins, and its Connector Query Guide lays out which data to pull from each connector. Quarterly mode gathers profit and loss figures. Year-end mode gathers contractor payments for 1099s. Both modes cover US federal tax, and the country check in the skill's Step 0 runs before any of these connector queries. The plugin's README adds that it does not provide tax advice and that outputs should be reviewed by you and, where appropriate, a qualified professional.